A freelance developer who bills clients for tooling costs updated her terminal coding assistant and noticed that a different top-tier model was answering. She needed its identifier and its prices for her records.

The tool was Claude Code, Anthropic's agentic coding tool, and the release was 2.1.280. That version added Claude Opus 5.5, whose model ID is `claude-opus-5-5`, and made it the default Opus model. The changelog lists it with a 1M context window and pricing of $4/$20 per Mtok (million tokens), with cache reads at $0.20/Mtok. That cache-read figure belongs to Opus 5.5; the price of a cache read differs by model. A later release, 2.1.354, made Claude Opus 5.6 the default Opus model on most plans and providers, and gave this command for going back:

```
/model claude-opus-5-5
```